A platform engineer whose company already runs everything on Google Cloud had missed Anthropic's developer conference in San Francisco and wanted to know whether anyone from Google had spoken there about working with Claude. One talk fit. At Code w/ Claude 2026 San Francisco, Ivan Nardini of Google Cloud gave a session titled "Building with Claude on Google Cloud." It took place on May 6, 2026, from 04:05PM to 04:35PM, in San Francisco, USA. Code w/ Claude is Anthropic's developer conference, and the San Francisco event was recorded, with keynotes, demos, and conversations with the teams behind Claude ready to replay. To catch up, the engineer could open the session's page on claude.com and choose "Watch recording."